**Decision Guide: Questions to Ask Before Adding Helena by Enrich Labs to Claude**

Helena by Enrich Labs appears in the Claude marketplace as an AI marketer for paid ads, SEO (search engine optimization), email, social and analytics. Four questions help a team compare its needs with what the listing describes.

**Does the team want an agent that acts as well as advises?** The plugin connects Claude to an AI marketing agent that the listing calls autonomous. It plans growth marketing and also executes it across connected channels, with one chat as the point of contact.

**Is the Enrich Labs account set up?** Helena draws on the brand and the integrations already connected to the user's Enrich Labs account. A team can check which integrations are connected there to see what the agent will have to work with.

**Is the default agent enough?** Requests go to Helena by default. Routing to another agent is described for Enterprise plans, which can send email requests to Angela, social listening to Kai, SEO and content to Sam, or paid advertising to Paul. A team that specifically wants Kai for social listening, for example, is asking for an Enterprise plan capability.

**Is shell execution acceptable?** The connector can execute arbitrary shell commands. They run in an isolated sandbox, and outbound network access is available from that sandbox. A team deciding whether to add the plugin has both details to weigh.